**Why two different search methods fit under one wrapper**

Combining semantic and lexical search without tightly coupling them depends on giving both implementations consistent method names. When each index offers `add_document()` and `search()`, one wrapper class can call them the same way. In the Python RAG (retrieval-augmented generation) pipeline taught in Building with the Claude API on Claude Academy, the wrapper is `Retriever`, and the two classes with nearly identical APIs underneath it are the embedding-based `VectorIndex` and the BM25-based `BM25Index`.